Dana coordinates onboarding at an architecture firm. Team leads often share projects with new hires before their first day, and she keeps a spreadsheet, filled in from chat messages, of what each person will get on arrival.

The Compliance API can replace those messages. `GET /v1/compliance/activities` returns a `pending_share_created` activity when a pending share of a project or skill is created for an email address that is not yet an organization member.

```
GET /v1/compliance/activities?activity_types[]=pending_share_created
```

Four string fields describe the share. `invitee_email` is the address it was created for, `resource_id` is the tagged ID of the shared resource, and `resource_type` is the type of that resource. `role` is the role that will be granted when the invitee joins the organization. A share can be withdrawn before then, which the feed records as `pending_share_revoked`.